**`telemetry_destination_workspace` entries**

`"telemetry_destination_workspace"` is the `type` value of the entry shown in the example 200 response of the Claude API's List Telemetry Destination Workspaces endpoint, which returns a telemetry destination's workspace list. Alongside `type`, the example entry in the `data` array carries `created_at` (a timestamp), `telemetry_destination_id` and `workspace_id`:

```json
{
  "created_at": "2019-12-27T18:11:19.117Z",
  "telemetry_destination_id": "telemetry_destination_id",
  "type": "telemetry_destination_workspace",
  "workspace_id": "workspace_id"
}
```